# Design note: limits on how Claude Code fetches marketplace plugins

A plugin entry in a Claude Code marketplace's `marketplace.json` causes downloads, and sometimes execution, on the machine of whoever installs it. The `npm`, `archive`, and `command` plugin source types each constrain that differently.

**Package scripts stay off.** An `npm` source is fetched with the user's own npm client, yet lifecycle hooks like `preinstall` and `postinstall` are never executed. The fetch also leaves dependencies out. If the package ships a supported lockfile next to `package.json`, a later step installs its Node.js dependencies, and scripts are disabled there too.

**npm traffic over `http` is narrowly allowed.** The `registry` URL has to use `https`, and a tarball link over `http` is refused. Both rules yield only when the target is the default npm registry of the person installing. Any other `http` registry ends the install before npm makes contact.

**Archives have a restricted address.** An `archive` source downloads a zip from `url`. The scheme must be `https://`, and the host can't be a loopback, link-local, or cloud-metadata address. Inside the zip, Claude Code accepts the plugin root at the top or one directory down.

**Archives can be pinned.** The `sha256` field takes the zip's digest as 64 hex characters in either letter case. Once it's set, a download with a different digest is refused.

```json
{
  "name": "formatter",
  "source": {
    "source": "archive",
    "url": "https://artifacts.example.com/formatter-2.0.0.zip",
    "sha256": "6bfa50e3d2e00c052b46abe51fff89346ac803e45771f76dcf6df1ab74cca5e1"
  }
}
```

**Commands have an off switch.** A `command` source runs a shell command locally to obtain the plugin directory. Administrators who don't want that can disable the type with `disableCommandPluginSources`.